**Q: I've used plan mode in Claude Code for months, but I'd like a second opinion on plans before any code gets written. Is there a pattern for that?**

One pattern from the Claude Code team at Anthropic uses two Claudes. Have the first Claude write the plan, then spin up a second Claude and ask it to review that plan as a staff engineer. The review fits the team's broader advice for complex tasks: enter plan mode with **Shift+Tab**, put your effort into refining the plan, and only then switch to auto-accept edits so that Claude executes it.